A team that has no dedicated platform or security group, whose spending limit is someone's runway, and whose deadline is tied to a funding milestone is working under startup constraints. Those three conditions, covering staffing, cost and timing, are how the word "startup" is defined for the AWS Startups Solution Architecture plugin, which is listed in the Claude marketplace.